# How to pull a month of chat project usage from the Claude API

These steps use Get Chat Project Usage (`GET /v1/organizations/analytics/apps/chat/projects`), which needs a Claude Enterprise plan and an API key with the `read:analytics` scope.

**1. Set the start of the range.** Send `starting_date` and leave `date` out, because a request uses one or the other. The value is an inclusive UTC date in YYYY-MM-DD format, 2026-01-01 or later. It switches on rollup mode, in which each entity gets a single row aggregated over the whole range.

**2. Set the end.** `ending_date` is exclusive, so covering all of March 2026 means ending on April 1. It works only alongside `starting_date`, cannot be later than today, and cannot be more than 366 days after the start. If you omit it, today is used. That default is resolved once, when the first page is served, and the same value is reused for the remaining pages.

```bash
curl -G https://api.anthropic.com/v1/organizations/analytics/apps/chat/projects \
    -H "Authorization: Bearer $ANTHROPIC_API_KEY" \
    -d starting_date=2026-03-01 \
    -d ending_date=2026-04-01 \
    -d limit=1000
```

**3. Follow the cursor.** `limit` accepts 1 to 1000 results per page and defaults to 100. When the response's `next_page` is not null, repeat the request with that opaque string as `page`. A null `next_page` means you have everything.

**4. Read the totals correctly.** Rollup mode adds up addable counters across the days. It never adds up a distinct count where adding could count something twice. Depending on the field, the range value is an exact recomputation over the window, an approximation with typical error under 2%, or null. Creation-event counts are the case where a per-day sum is used and is itself exact, since their daily values cannot overlap.